**Specificity: where AI fabrication concentrates**

Specificity is the zone where fabrication by generative AI concentrates, according to Claude Academy's lesson on Next Token Prediction (the word-by-word generation of answers based on what tends to follow what). The term covers precise details: names, dates, statistics, citations, URLs and quotes. A simple rule follows for anyone reading AI output: the more precise a claim is, the more it warrants verification.